Reviewing logs for a game studio's player-support bot, an engineer spots a message that finished normally yet still contains a request to grant in-game items. The turn had gone through a fallback after a model refused. Should the grant go ahead?

It should not. After a fallback, a tool-runner turn with `stop_reason === "end_turn"` can still hold the refused model's `tool_use` call. A streaming loop over the TypeScript SDK's tool runner (`client.beta.messages.toolRunner` with `stream: true`) should break without running tools when a turn has a `tool_use` block and ended with `end_turn`.

```typescript
for await (const messageStream of runner) {
  const message = await messageStream.finalMessage();
  const hasToolUse = message.content.some((b) => b.type === "tool_use");
  if (message.stop_reason === "refusal") break;
  if (hasToolUse && message.stop_reason === "end_turn") break;
}
```

Checking for `refusal` alone misses this case, because the stop reason here is `end_turn`. Both checks go after `finalMessage()` on every turn.